"Who actually built this, and has anyone confirmed who they are?" The office manager of a small architecture studio asked that when a colleague wanted to add a plugin connecting AI tools to his Mac clipboard history. She keeps a list of the studio's software vendors and needed a name for it.

The plugin was Pasteapp, a local MCP server bridge for Paste, and its Claude marketplace listing answers both parts of her question. The maker is Paste Team ApS, whose site is https://pasteapp.io. The listing's developer tier for Pasteapp reads Verified.

That label has a stated meaning: "Verified plugins come from developers whose identity Anthropic has verified." So the Verified tier tells her that Anthropic has verified the identity of the developer behind Pasteapp. She recorded Paste Team ApS as the vendor, along with its web address and the Verified tier.